**`GRADER_MODEL`: a fixed judge for Claude benchmarks**

`GRADER_MODEL` is the constant in the Claude Cookbook's Python agentic search harness that names the model used to judge answers, and it is set to `claude-opus-4-6`. It stays the same whatever value `MODEL`, the model under test, is given. Grading with the model under test would make scores incomparable across models, so the two settings are kept separate:

```python
MODEL = "claude-sonnet-5-5"
# Hold the grader model fixed so scores are comparable across the model under test.
GRADER_MODEL = "claude-opus-4-6"
```